Search result content blocks (`"type": "search_result"`) exist on Claude Platform to solve source attribution in RAG (Retrieval-Augmented Generation) applications, which answer questions from retrieved documents. With citations enabled on the blocks, a supported model such as claude-opus-5 cites the developer's material the same way it cites web search results. Each citation carries the `source` and `title` values that the developer put on the block, so an answer can be traced to a specific document.